An on-call engineer at a subscription software business is tired of being the person who spots a failed pipeline and asks someone, or something, to look at it. She wants evidence that an agent can start by itself and finish with a usable change.

The CircleCI case study on claude.com gave two figures for Chunk, CircleCI's maintenance agent built with Claude. More than 4 in 5 Chunk tasks triggered automatically at the point of failure, without a human needing to step in. The rate at which Chunk converted tasks into completed pull requests had more than doubled since launch. The case study read that second figure as a sign that Chunk was getting better at knowing when it had enough confidence to propose a fix.